`client.organization.workspaces.members.update` changes a member's role in a Claude Platform workspace, and `client.organization.workspaces.members.remove` takes the member out. Both are Admin API calls in the Anthropic Python SDK and need Admin API credentials.

```python
import anthropic

client = anthropic.Anthropic()

client.organization.workspaces.members.update(
    "user_01WxYzAbCdEfGhJkMnPqRsTu",
    workspace_id="wrkspc_01JwQvzr7rXLA5AGx3HKfFUJ",
    workspace_role="workspace_admin",
)

client.organization.workspaces.members.remove(
    "user_01WxYzAbCdEfGhJkMnPqRsTu",
    workspace_id="wrkspc_01JwQvzr7rXLA5AGx3HKfFUJ",
)
```

The user ID is the positional argument in each, with `workspace_id` as a keyword. That differs from `members.add`, whose positional argument is the workspace ID.